# Decision Guide: Lead, Fast Follow, Monitor or Ignore

The competitive-brief skill, part of the product-management plugin in Anthropic's knowledge-work-plugins repository, offers a way to decide what to do about a market trend.

**First, is the trend signal or noise?** In the skill's terms, a signal is a trend backed by behavioral data, growing investment, regulatory action or customer demand. Noise is a trend with nothing behind it except media hype, conference buzz, or competitor announcements that lack customer traction.

**Second, does it show up among your customers?** The skill advises testing the trend against your own customer data. It also advises wariness toward "trend of the year" hype cycles: a topic can dominate industry conversation and still leave your customers materially unaffected for years.

**Third, for a significant trend, which response fits?**

| Response | What you do | What the skill notes |
|---|---|---|
| Lead | Invest early and try to define the category or approach | High risk, high reward |
| Fast follow | Wait for early signals of customer demand, then move quickly | Lower risk but harder to differentiate |
| Monitor | Track the trend without investing yet | Set triggers for when to act |
| Ignore | Explicitly decide the trend is not relevant to your strategy | Document why |

**What governs the choice?** The skill names four factors: your competitive position, your customer base, your resources, and how fast the trend is moving.

The two responses that involve no investment each still require work. Monitoring needs triggers that say when to act, and ignoring needs an explicit decision with the reasons written down.